**Worked example: four requests for ZDR at one vendor**

A software vendor builds on the Claude API. Anthropic told it that its customers (end customers) apply directly for zero data retention (ZDR) on Covered Models, using an enrollment link from the vendor. Four companies ask for ZDR.

**Company A** is an established business with public records that Anthropic can verify. It signed directly with the vendor and uses the product for its own internal business. It meets all three conditions, so the vendor creates a user profile with `access_type` left at its default, `application`, and attributes A's requests with that profile's ID. A has no Anthropic organization, so it creates one from the link, and an admin of that organization applies in the Verification Portal at portal.anthropic.com. The vendor warns A that Anthropic's review can take several weeks.

**Company B** has the same qualifications and was already approved by Anthropic. It gets a user profile and a link too, but it only links the user profile. No second application is needed.

**Company C** buys API access from the vendor, which makes its user profile `passthrough`. ZDR isn't available to it this way, so the vendor sends no link.

**Company D** reaches the product through another firm and has no direct agreement with the vendor. It fails one of the required conditions. Links go only to customers who need ZDR and are likely to qualify, so D isn't referred.